**Is it always both images when the proxy decrypts all of the tunnel's traffic? I'd like to maintain fewer custom builds.**

It depends on how your Claude Enterprise MCP tunnel gets its certificates. When a TLS-intercepting forward proxy inspects every connection from the tunnel stack:

| Install | Images that need the forward proxy's certificate authority (CA) |
| --- | --- |
| Uses a setup token | `tunnel-gateway` and `tunnel-client` |
| Your own certificates, no setup token | `tunnel-client` only |

So you get down to one build only with your own certificates and no setup token. A running install whose CA came from the setup component still follows the first row after its token is revoked. Inspect all connections only if you trust the forward proxy with both the setup token and the connect token.